Someone who wants structured lessons on steering, configuring, automating and verifying work in Claude Code can find them in one Claude Academy course. That course moves through four teaching sections titled "Steer the work", "Configure Claude", "Automate repeat work" and "Verify and share", and a quiz follows the last of them. Its name is "Claude Code in action".